Before a ski resort's guest assistant gains bulk jobs, stored trail maps and links to outside servers, its developer tries each addition. Every call succeeds, so she assumes that they all handle data as plain messages do.

Success proves nothing here. In the Claude Messages API, these platform features qualify for neither zero data retention (Legacy ZDR or the beta EFS ZDR) nor HIPAA readiness:

- Agent Skills
- Batch processing
- Files API
- MCP connector
- MCP tunnels (research preview)
- Programmatic tool calling
- Dynamic filtering for web search and web fetch

Developers should not rely on the API to block an ineligible feature. Under ZDR, whatever data the feature handles falls outside the arrangement and follows that feature's own retention policy, such as 29 days for batches. Under HIPAA readiness, protected health information should not be sent through any of them.